**I turned off standing approvals, yet a scheduled Code task still runs an MCP tool unprompted. Why?**

Claude Desktop on 3P, with `mcpPersistentAlwaysAllowEnabled` at `false` and `mcpScheduledTaskApprovalLifetimeDays` at `0`. I thought that wiped everything.

**Answer:** Those keys don't clear Claude Code's own settings files. In Code sessions, an allow rule already stored there, such as one saved when a user chose **Always allow** before you set the lifetime key, keeps allowing the tool until someone removes it. For a scheduled task, look in the project's `.claude/settings.local.json` file.

The exception is the built-in Microsoft 365 connector's write tools. Claude Desktop ignores a saved rule for them while `mcpPersistentAlwaysAllowEnabled` is `false`, and a saved rule doesn't allow them in a scheduled task's run in the Code tab.